`agent-proxy-network` is the example NetworkPolicy for Claude Code's self-hosted Agent Proxy when runners are in the same Kubernetes cluster. With `podSelector: {}`, it covers every pod in the `agent-proxy` namespace. Ingress is allowed on port 8443 from runner pods and on port 8081 from a monitoring namespace. Egress is allowed to `kube-dns` on port 53 over UDP and TCP, and to `0.0.0.0/0` and `::/0` except blocked ranges. Pods started by your `spawn-runner` hook need the `app: claude-runner` label too. The runner rule looks like this:

```yaml
ingress:
  - from:
      - namespaceSelector:
          matchLabels:
            kubernetes.io/metadata.name: claude-runners
        podSelector:
          matchLabels:
            app: claude-runner
    ports:
      - port: 8443
```